The `uprof_` ID of a deleted user profile (an end customer's record on Claude Platform) gets a `404` from the Claude API's user profile endpoints once the delete is done. Inference behaves differently. Requests carrying that ID can still succeed for up to about 10 minutes. Past that window, the platforms that check the ID on every request reject them with a `400`. No matter which platform you're on, stop sending the deleted ID.